A policy analyst in Brussels is updating a timeline of Europe's AI rules and has heard that several deadlines were renegotiated in spring 2026. The AI Governance Currency Watch, a reference file in Anthropic's AI Governance plugin (anthropics/claude-for-legal), last verified 2026-05-10, summarizes the Digital Omnibus provisional agreement of May 7, 2026.

According to the file, the agreement moved the EU AI Act national sandbox deadline to August 2, 2027, shortened the transparency grace period to 3 months (new deadline December 2, 2026), added a prohibition on AI-generated NCII/CSAM and settled the high-risk deferrals. The final text was still pending formal adoption by the Council and Parliament, and the entry is flagged `[verify adoption status]`. The analyst should confirm whether adoption has happened before showing these dates as final.